Current DeFi positions in TRES Finance come back with `walletIdentifier`, `displayName`, `positionType`, `platform`, `fiatValue`, `id` and a nested `children { symbol amount assetIdentifier fiatValue }` selection. Getting them requires an array of wallet addresses in `walletIdentifiers` and a `platform` enum value like `ETHEREUM`, `POLYGON` or `ARBITRUM`; an `application` filter should always be added too. The GraphQL query is `getStatelessWalletsPositions`, as used by the TRES Finance plugin's `tres-asset-balance-validation` skill for Claude Code:

```graphql
getStatelessWalletsPositions(walletIdentifiers: ["0x..."], platform: ETHEREUM, application: "aave-v3") {
  walletIdentifier displayName positionType platform fiatValue id
  children { symbol amount assetIdentifier fiatValue }
}
```